**Q: I went with an API key, so I figured the `ant` CLI was only for logging in and skipped it. Now the CLI examples in the Claude Managed Agents quickstart won't run. What did I miss?**

The CLI itself. An API key replaces the `ant auth login` step, but the quickstart's CLI examples still need the `ant` tool on your machine. Install it with the curl script (macOS, Linux or WSL), Homebrew (macOS) or `go install`. The script route is:

```bash
curl -fsSL https://platform.claude.com/install/ant.sh | sh
```

After that, your key works as is, because the CLI automatically reads `ANTHROPIC_API_KEY` just as the SDK does. Managed Agents is a beta feature, and these examples target the Claude API.